Five Fable and Mythos models support thinking titles on the `bedrock-runtime` endpoint of Amazon Bedrock: Claude Fable 5.2, Claude Fable 5.1, Claude Fable 5, Claude Mythos 5.2 and Claude Mythos 5.1. Titles are short status lines streamed while the model thinks, and support here is in beta on the Messages API with the `thinking-display-titles-2026-12-01` header. Claude Mythos 5 and Claude Mythos Preview do not appear on this endpoint's list.